**Reacting to auto mode denials in Claude Code**

To record what auto mode blocks, change configuration in response, or let the model know it may try a denied call again, you need a hook (a handler that Claude Code runs automatically) that fires on classifier denials. Two no-verdict cases are covered as well. In one, the classifier returned a response that didn't parse. In the other, its own request was refused by a safety check outside auto mode. The Claude Code event that fires in all of these situations is `PermissionDenied`.